**I'm new here. Our store's assistant takes requests like "a waterproof jacket for hiking." What decides whether it's promptable: the typing or the results?**

The results decide it in this case. Claude Platform classifies a retail shopping assistant as non-promptable, because of limited output, when it returns matching listings from your catalog, even though end customers describe what they want in their own words. The same assistant is promptable if it returns Claude's unrestricted replies alongside the catalog listings. For the jacket request, a set of matching jackets from your catalog keeps the offering non-promptable. Showing those jackets together with an unrestricted reply from Claude puts it in the promptable group.